**Q: If I send a hillclimb `report.html` to a teammate, will adapter errors with my machine's full paths be inside it?**

The adapter's diagnostic fields won't be. In the Claude API skill's hillclimb eval tooling, the adapter reports problems through `warnings`, `errors` and `trace_stats`. Those three can contain absolute paths and filesystem error text, so `build-report.mjs` strips all of them before it writes `state.json` or `report.html`. The adapter's `load()` function still returns them in memory, and they are printed to stderr only under `--check`. Your teammate therefore can't diagnose adapter trouble from the report or the state file. If that's what you want help with, run with `--check` and share the stderr output.